Priority Tier doesn't carry over to Claude Fable 5.2. Claude Opus 4.8 supports it, so an organization may hold a Priority Tier commitment while its workloads run on `claude-opus-4-8`. Requests moved to `claude-fable-5-2` go to a model without Priority Tier support. An organization with such a commitment should plan capacity for the migrated traffic separately, as a distinct item on its Claude Fable 5.2 migration checklist.